**New to this cluster:** The rollback commands I inherited for self-hosted Claude Managed Agents use `$server`, but it's blank in my shell. What is it supposed to hold?

**Answer:** It holds the name of your server's Deployment, which the commands that stop the servers and read the migration log both use. Look it up by its role label in the `cma-server` namespace:

```bash
server=$(kubectl -n cma-server get deployment -l anthropic.com/role=server -o jsonpath='{.items[*].metadata.name}')
echo "$server"
```

The `echo` confirms that the lookup found something. When it prints nothing, check that `kubectl` points to the right cluster before you go any further with the rollback.